# Worked example: exposing an internal docs server to claude.ai from Kubernetes

Suppose a company on the Claude Enterprise plan runs a Model Context Protocol (MCP) server for its internal documentation inside a Kubernetes cluster. It wants members to use that server from claude.ai as a custom connector. An MCP tunnel does this through a tunnel stack, a few containers from Anthropic's published images that run in the company's own network. Anthropic has already turned on tunnels for this organization.

**Choosing the installer.** Kubernetes deployments of the stack are set up with Helm, so the infrastructure team uses Helm and plans to finish by testing a tool call.

**Getting traffic out.** The cluster sends its external traffic through an HTTP forward proxy. The stack depends on outbound connections, and an HTTP forward proxy is a supported way for it to reach Anthropic. The `tunnel-client` container opens those connections with a connect token.

**Naming the route.** A route maps a name to the server's internal URL, and the name becomes a subdomain of the tunnel domain. With tunnel domain `abc123.tunnel.anthropic.com`, route name `docs` and server path `/mcp`, the connector URL is:

```
https://docs.abc123.tunnel.anthropic.com/mcp
```

An Owner adds that URL under **Organization settings > Connectors**.

**Confirming that it works.** An engineer suggests pasting the URL into a browser tab. That check can't validate the deployment, because Claude is the only sender that can make requests to a tunnel domain, and `curl` is ruled out for the same reason. The team runs the test from Claude instead, by having Claude call one of the documentation server's tools through the new connector.